**Delivery limits on `classifierContext` in Claude Code**

`classifierContext`, the note a `PostToolUse` hook sends to the auto mode classifier in Claude Code v2.1.236 or later, has delivery limits. Notes for one tool call are capped at 2,000 characters, a cap shared by every hook responding to that call, and the rest is truncated. The field is ignored when the hook runs in the background, because that response arrives after Claude Code records the tool result. Notes on calls to some read-only tools, including `Read`, `Grep` and `Glob`, are discarded.